After locking down which tool servers Claude Code may load, a university's systems administrator gets a broader assignment: bring several departments onto Claude Enterprise. His notes hold open questions about signing in with the existing identity system, provisioning accounts, keeping track of who holds a seat, and the order in which to launch.

The Claude Enterprise Administrator Guide is the resource that matches those questions. It is available at https://claude.com/resources/tutorials/claude-enterprise-administrator-guide and covers four areas: SSO (single sign-on), SCIM (a standard for provisioning user accounts), seat management, and a rollout playbook.

He uses the guide for the organization-wide setup and keeps his Claude Code controls for MCP servers, such as `allowedMcpServers` and `deniedMcpServers`, as their own piece of configuration. When the launch introduces a new MCP restriction, he tells affected users which servers are blocked, because a server that silently disappears gives them no signal that policy caused it.